One identifier, such as `sevt_01abc...`, follows a reply through its whole life on a Claude Managed Agents (beta) stream with previews on. It appears as `event.id` in `event_start`, as `event_id` in every `event_delta`, and as `id` in the buffered `agent.message`. A client records it at the start, builds displayed text by appending `delta.content.text` under `(event_id, delta.index)`, creating the entry at an index's first delta, and finally drops that text in favor of the buffered content. These steps make up the manual accumulate-and-reconcile pattern.